A forecast with `confidence` below 0.6 blocks automatic purchase orders in Anthropic's StockPilot inventory workshop. Two steps replace the order. First, an escalation carrying the `flags` from the forecast goes to `/mnt/user/sinks/outbox.jsonl`, written with the escalation template of the notify-templates skill. Second, Claude's final answer is to state the quantity it recommends, that a human needs to review it, and the reason. The rule matters only if a forecast was actually obtained, and the reorder-policy skill calls it the "Confidence guard."